Two engineers connecting a ticketing system to AI agents disagree. One wants a separate tool for every operation the system's API offers; the other wants a few larger tools that each handle a whole job. They do not know which applications their customers will use.

Anthropic's mcp-builder skill, a guide to building MCP (Model Context Protocol) servers in the anthropics/skills repository, advises balancing the two. Comprehensive API endpoint coverage gives agents flexibility to compose operations, while specialized workflow tools can be more convenient for specific tasks.

The skill notes that performance varies by client: some clients benefit from code execution that combines basic tools, and others work better with higher-level workflows. Its tiebreaker fits these engineers, who cannot predict the client: "When uncertain, prioritize comprehensive API coverage."